An intern named Noel is asked to tidy the instructions for a Claude Code shortcut that new hires find confusing. The text is one dense paragraph, it calls the same thing by three names, and it assumes years of experience.

Five style recommendations for slash command documentation come from the command-development skill in the plugin-dev plugin. Writing should be clear and concise, with no unnecessary words. It should use active voice: "Run the command" rather than "The command can be run". Terminology should be consistent, with the same terms used throughout. Formatting should make use of headings, lists and code blocks. Finally, the text should be accessible, which the skill defines as assuming the reader is a beginner.

Noel cuts the padding, turns passive sentences into direct instructions, and picks one name for each thing. He splits the paragraph under headings, puts invocations in code blocks, and rewrites the steps for a beginner.